Should one AI model handle everything? A software architect asks this because her product mixes long, difficult reasoning jobs with simple ones that just pull fields out of documents. Eve Legal, which runs an AI platform for plaintiff-side law firms, splits such work by difficulty. At the time of Anthropic's case study on the company, Claude Opus 4.8 was the production default for the platform's most complex work. Eve routed its hardest scenarios and its long, multi-turn tasks to Claude Opus, and it used Claude Sonnet for lighter extraction work. Eve evaluates model candidates on its own proprietary benchmark, PlaintiffBench, around 420 test suites run against every model it uses, and Chief Product Officer Matt Noe said Eve moves forward on a model only with confidence in those benchmarks.